An open-source maintainer has blocked his repair agents from running the compiler, and now he is running each build himself and pasting the errors back to them. After three rounds he is tired of it.

In Step 4 of the Claude Code Migration Kit, the standard transport for build results while the denies (the configured bans on expensive operations) are active is `scripts/build_daemon.sh`. The maintainer starts it once. From then on it reruns the build when the tree changes, and the fixer agents consume the numbered `migration/build-output-rN.txt` files.

The kit's README records that a human relayed every build by hand in one early test, and it calls that approach "fine for a couple of rounds, not for fifty."